**Review checklist: using a smart report to spread what works**

An engineering lead on a Claude Enterprise plan has a finished smart report, Claude's analysis of a sample of the team's transcripts. This checklist covers the sections that point to practices worth spreading. If the organization uses zero data retention for Claude Code, the report covers chat and Claude Cowork and leaves out Claude Code.

- [ ] **Open "Complex, autonomous work."** The sessions here scored highest on task complexity, time saved, how long Claude worked on its own, and the expertise required.
- [ ] **Scan "New to the organization."** It shows work that was new to your organization.
- [ ] **Scan "Automating their own work."** It shows work that people have automated for themselves.
- [ ] **Check "Custom insights."** If your organization added questions, Claude answered them for every analyzed session. Each answer comes with its share of sessions and spend. Select a bar to see the sessions that fall under that answer.
- [ ] **Work through "Recommendations."** The report's suggestions are brought together in one list. Look for recurring workflows to turn into skills, examples of complex work from across the team, and rules to add to your code repository.
- [ ] **Send findings onward.** To get a finding to the people who can act on it, share it as an artifact. A recurring workflow, for example, can go to whoever will package it as a shared skill.

Keep the review on adoption and on planning investment in Claude. Smart reports aren't designed for evaluating individual performance or making employment decisions and should not be used for either, including when a session ranks highly for complexity.